A client that sends every file ID it meets in the Claude Compliance API to a single set of endpoints will see most succeed and one form fail. Entries from a chat message's `files` array, project file IDs such as `claude_proj_file_...`, and the `claude_file_...` entries of `generated_files` are all accepted at `/v1/compliance/apps/chats/files/*`. The `claude_gen_file_...` form is rejected there with a 400 `invalid_request_error` (`Invalid claude_file_id format: '...'`). For content or metadata, that form belongs at `/v1/compliance/apps/chats/generated-files/*`.